**Which kinds of tools does the Enterprise Search digest look at, and what are those odd names with double tildes?**

The digest skill in Anthropic's Enterprise Search plugin tells Claude to identify which MCP sources are connected, meaning the tools added in the user's MCP settings, with the same approach as the plugin's search command. The double-tilde names are placeholders for six categories:

- ~~chat: channels, DMs, mentions
- ~~email: inbox, sent, threads
- ~~cloud storage: recently modified docs shared with the user
- ~~project tracker: tasks assigned, completed, commented on
- ~~CRM: opportunity updates, account activity
- ~~knowledge base: recently updated wiki pages

The plugin's CONNECTORS.md file is the place to look up unfamiliar placeholders or check which tools are connected.